Ample Computer, the website and app hosting plugin in the Claude marketplace, offers two ways to sign in: with Google, or with a code sent to the user's email. Its listing states that new accounts begin on the free plan and that the user does not need a credit card.